The client builder's `middleware()` method registers code that the Anthropic Rust SDK (in beta) runs around each request to the Claude API. You build that code with `middleware::from_fn()`, passing an async closure with two arguments, `request` and `next`. Inside it, `next.run(request).await?` produces the response, and the closure returns it with `Ok(response)`. This example logs each status:

```rust
let log = middleware::from_fn(async |request, next| {
    let response = next.run(request).await?;
    println!("{}", response.status());
    Ok(response)
});
let client = ClientBuilder::from_env().middleware(log).build()?;
```